The MCP Registry API is how downstream aggregators, such as marketplaces for Model Context Protocol (MCP) servers, obtain new server metadata from the official MCP Registry. The expected usage pattern is to pull on a regular but infrequent schedule, with once per hour as an example. Because the registry is in preview, an aggregator should be aware that breaking changes or data resets may occur before general availability.